**How to supply credentials to the Anthropic Python SDK**

Getting a key to the client takes little code, because the SDK's `Anthropic` class looks for it in a known place.

**1. Put the key in the environment.** By default, the client takes its API key from the `ANTHROPIC_API_KEY` environment variable. These two constructors therefore behave the same way:

```python
import os
from anthropic import Anthropic

client = Anthropic(api_key=os.environ.get("ANTHROPIC_API_KEY"))
client = Anthropic()
```

**2. Keep the key out of your repository.** The python-dotenv package works with a `.env` file, where the key can live instead of in source control:

```
ANTHROPIC_API_KEY="my-anthropic-api-key"
```

**3. Check what kind of key you hold.** A personal key or a service account key can be scoped to the organization. With such a key, set the workspace ID in the `anthropic-workspace-id` request header. The SDK has a per-request option for selecting the workspace.

**4. Consider the alternative.** API keys are not the only authentication option for the Claude API. Workload Identity Federation is another.

**5. Send a synchronous request.** With the variable set, a blocking call needs a token limit, a list of messages and a model:

```python
from anthropic import Anthropic

client = Anthropic()

message = client.messages.create(
    max_tokens=1024,
    messages=[{"role": "user", "content": "Name three rivers in Asia."}],
    model="claude-opus-5-6",
)

for block in message.content:
    if block.type == "text":
        print(block.text)
```

The reply arrives as content blocks in `message.content`, so the code tests each block's `type` before reading `block.text`.